To size up an FX carry trade with spot rates, forwards, the volatility surface and historical context in one pass, users of the LSEG Financial Analytics Plugin run `/analyze-fx-carry`. Background on how carry works, on carry-to-vol ratios, and on how G10 and EM (emerging market) carry dynamics behave comes from a skill in the same partner-built plugin, named `fx-carry-trade`.